**Applying chart 3 to a chart 2 MCP tunnel release**

Pointing a Helm release that runs chart 2 at the chart 3 address makes setup for a Claude Enterprise MCP tunnel fail. Remaining on chart 2 takes two things: the chart address containing `mcp-tunnel`, regardless of the install's name, and values without `tunnel.connectTokenSecret`. Moving to chart 3, whose address contains `tunnel`, goes through the upgrade from research preview and uses a new `values.yaml`. The failure is logged as `this release runs chart 2.x, and this is chart 3.x`.